# Questions and answers: where an Amazon Bedrock bearer token goes in each Claude client

A bearer token is a single value that authenticates Claude requests to Bedrock's `bedrock-runtime` endpoint in place of AWS credentials. Each Anthropic tool has its own slot for it.

**Why does the Python client take the token as `api_key`?**
That option is where `AnthropicBedrock`, imported from `anthropic`, accepts a Bedrock bearer token: `AnthropicBedrock(api_key="your-bearer-token", aws_region="us-west-2")`.

**Is TypeScript the same?**
Yes, with camel-case names. Import the class from `@anthropic-ai/bedrock-sdk` and write `new AnthropicBedrock({ apiKey: "your-bearer-token", awsRegion: "us-west-2" })`.

**What does C# expect?**
C# uses a dedicated type from the `Anthropic.Bedrock` namespace, with `BearerToken` and `Region` properties:

```csharp
var client = new AnthropicBedrockClient(
    new AnthropicBedrockApiTokenCredentials { BearerToken = "your-bearer-token", Region = "us-west-2" }
);
```

**Why does the Go setup import an AWS package?**
The token lives on an `aws.Config` from `github.com/aws/aws-sdk-go-v2/aws`. The provider function and `WithConfig` come from `github.com/anthropics/anthropic-sdk-go/bedrock`.

```go
cfg := aws.Config{
	Region:                  "us-west-2",
	BearerAuthTokenProvider: bedrock.NewStaticBearerTokenProvider("your-bearer-token"),
}
client := anthropic.NewClient(bedrock.WithConfig(cfg))
```

**How does the `ant` CLI get the token?**
It looks in the environment variable `AWS_BEARER_TOKEN_BEDROCK`. This command calls Claude Opus 5.6, a Covered Model whose data retention requirement must be met beforehand:

```bash
AWS_BEARER_TOKEN_BEDROCK="your-bearer-token" ANTHROPIC_BEDROCK_REGION=us-west-2 \
  ant messages create --model us.anthropic.claude-opus-5-6 --max-tokens 1024 \
  --message '{role: user, content: "Hello!"}'
```

**Does that command suit Claude Opus 4.6 as written?**
No. The CLI sends API version `2026-10-21` by default, and models numbered 4.6 or lower don't support it on Bedrock. For those models, supply a request body on stdin that sets `anthropic_version` to `bedrock-2023-05-31`.